**After a change in Claude Tag, which settings did it affect?**

Debugging often starts with a suspicion that a recent change altered something. For an organization working with the Claude Tag API (a beta, for Claude Enterprise organizations only), there is a direct way to check which settings a given change touched. That information is in the Claude Tag Activity Feed events.